**I've never used Cue — Beyond Slides. Once I've handed over my notes, can I look at the result on my own and make changes before I stand up in front of anyone?**

Yes. The Claude marketplace listing for the Cue — Beyond Slides plugin describes three steps that follow the notes. First you open a private preview of the presentation. Then you revise it in Claude. Finally you present it with cue. The listing puts the sequence in one line: "Open a private preview, revise it in Claude and present with cue." So the revising and the presenting happen in different places, with Claude used for the changes and cue used to deliver the presentation.